**Can I keep my agent's skills in S3? And do the ready-made ones come along on Bedrock?**

S3 works under one condition. In Claude Managed Agents on Amazon Bedrock (beta), a skill is a folder. That folder can sit in the sandbox where the session's tools run, or in Amazon S3 when the sandbox is Amazon Bedrock AgentCore Runtime. For a session whose tools run on your own machine, put the skill folders in the sandbox.

No ready-made skills come along: there are no prebuilt skills on Amazon Bedrock. There is also no Skills API, so steps in the Claude API guides that use it don't apply. AWS's "Add tools and skills" page has sample requests that use skills.